After hosting an hour-long webinar, a marketing coordinator at a software firm has only a link to the recording and a request from his manager for short posts by Friday. The Descript plugin for Claude accepts three starting points: a file, a link, or the user's Descript drive. His link is therefore enough to begin. The next step is to describe the result he wants in ordinary language. Turning a webinar into short social clips for TikTok, Instagram, or YouTube is one of the jobs named in the plugin's marketplace listing. The same approach applies to the two other jobs it names, cleaning up a podcast episode and cutting an interview down to its best moments.